**One agent, lots of users, each with their own Slack login. How does a Claude Managed Agents session pick up the right person's MCP credentials?**

The credentials arrive when you create the session. In Managed Agents, an agent lists its MCP servers in `mcp_servers` with no auth attached. The secrets, such as a Slack OAuth token or the GitHub MCP credential, live in vaults, and each session names the vaults it uses in `vault_ids`. With the Ruby SDK's beta calls:

```ruby
session = client.beta.sessions.create(
  agent: {type: "agent", id: agent.id, version: agent.version},
  environment_id: environment.id,
  async_tools: {type: "enabled"},
  vault_ids: [vault.id]
)
```

Pass the vault that holds credentials for the MCP server URLs your agent declares. The agent is persistent, so create it once during setup, store its ID, and change the vault you attach from one session to the next.